A home-lab hobbyist named Wen runs a tool server on a small device on his local network. Its login hands out tokens from a plain `http://` address, and Claude Code refuses to finish signing in.

Claude Code v2.1.323 or later sends OAuth credentials for Model Context Protocol (MCP) servers only to a token endpoint on HTTPS or at `localhost`, `*.localhost`, `127.0.0.1`, or `::1`. Starting it with `MCP_SDK_GENERATION=v1` turns on compatibility mode, in which token requests can go to an `http://` endpoint elsewhere.

The same mode relaxes a second check. An MCP OAuth sign-in continues when the authorization response names an unexpected issuer, or names none although the server's metadata promises one. Wen would therefore be exposed to authorization server mix-up attacks, and his credentials could travel unencrypted. If he uses the variable, he should remove it once the server works without it.